**Is "always stateless" still true of the Messages API?**

*I learned that the Claude Messages API never remembers anything between requests. Has that changed at all?*

Stateless remains the default: each request carries the full conversation history. There is now an option, in beta, called message threads. With a thread, the API can keep the conversation, and each later request sends just the new messages. Treat this as a convenience with limits. A thread is best-effort and short-lived, which means your application still has to hold the entire conversation itself. For planning, expect a thread to expire 5 minutes after the last response that the API stored. Every thread is deleted no more than 1 hour after its last use.